A product owner at an online pet-supply shop has a wish list for automating his support center: opening hours, agent skills, text messages, call recordings. Before briefing a developer, he asks which areas Zoom's API reaches at all.

The Zoom plugin for Claude, partner-built and kept in Anthropic's knowledge-work-plugins repository, has an inventory of the Zoom Contact Center API that sorts operations into 25 named groups called tags. They are Address Books, Agent Statuses, Asset Library, Call Control, Campaigns, Dispositions, Engagements, Flows, Inboxes, Logs, Messaging, Notes, Operating Hours, Queues, Recordings, Regions, Reports V2 (CX Analytics), Reports (Legacy Reports), Roles, Routing Profiles, Skills, SMS, Teams, Users and Variables.

By name, his list lines up with Operating Hours, Skills, SMS and Recordings. The developer then reads the endpoints under those tags in `contact-center.md` to see which operations each one offers.